Docker environments have a weaker sandbox mode available in Anthropic Sandbox Runtime (srt), Anthropic's OS-level sandboxing tool. That mode stays off until it is switched on with the boolean `enableWeakerNestedSandbox`, which defaults to false. A separate need is to disregard sandbox violations at chosen paths for chosen commands. For this, srt takes an object that maps command patterns to arrays of paths, and the option is called `ignoreViolations`.